Section 10.1.8, Quality Assurance and Quality Control, in the NIH/FDA clinical trial protocol template of the clinical-trial-protocol skill (Anthropic's healthcare repository) is where a protocol briefly describes its plans for quality management. The template defines quality management as "the system for assessing the quality of processes within a system." It says that quality management encompasses two components: quality assurance, abbreviated QA, and quality control, abbreviated QC.